Telling Anthropic the outcome of a safety investigation requires no names, evidence or Transcripts, only whether a violation was found. A team that considers the case mistaken sends `no_violation`. Whatever extra detail the team volunteers is kept as part of the case, and no later edit or addition is possible, because answering closes it. This one-time statement is the Safety Case Response, which answers a Safety Case in the Enterprise Frontier Safeguards beta.